**I set `safeguards_storage` to `internal` to drop our S3 bucket. Is there anything else on the workspace I could have missed?**

Possibly `transcripts_storage`. With Enterprise Frontier Safeguards (EFS, in beta), a workspace's `inference_data_privacy` object holds two storage fields that can name a customer-owned bucket, and detaching through the Admin API means switching every field that names it to type `internal`. One request can cover both, as in this Python call, which also turns Anthropic Human Review on because Anthropic might refuse a detach that leaves it off:

```python
import anthropic

client = anthropic.Anthropic()

client.beta.organization.workspaces.update(
    "wrkspc_01JwQvzr7rXLA5AGx3HKfFUJ",
    inference_data_privacy={
        "safeguards_storage": {"type": "internal"},
        "transcripts_storage": {"type": "internal"},
        "human_review": {"type": "enabled"},
    },
    betas=["efs-2026-10-01"],
)
```

A detach, just like an attach, doesn't take effect right away, so keep the bucket in place afterward.